When a dispute looms, a hospital system's litigation counsel has to tell employees to preserve records, remind them periodically, and lift the instruction once the matter closes. She would like those notices in her department's existing wording. In the litigation-legal plugin of Anthropic's claude-for-legal repository, the in-house path of the `/cold-start-interview` skill gathers what is needed under House style. It captures three things about legal holds: the template, the issuance protocol and the refresh cadence. Her hold template is requested as a seed document, an existing file shared during the interview. These inputs feed the `/legal-hold` skill, which issues, refreshes and releases holds using the house template she provided.